A marketing analyst named Gabriel has a script that lets Claude reach an outside tool server through the Claude API. It worked last week, and today every such request is forbidden. He checks the server name twice and finds nothing wrong with it.

The error is HTTP 403 with the code `organization_mcp_servers_disabled`. The Claude API beta reference explains that an admin of the organization has turned off MCP servers in the Console, so the request cannot use `mcp_servers`, the field where a request names its MCP servers. The cause is an admin's setting, so renaming the server will not help. A name the model rejects produces a different error, `mcp_server_name_invalid`, with status 400.

Gabriel now knows the question is one for an organization admin. The `details` field is a `BetaOrganizationMCPServersDisabledErrorDetails` object with `error_code: "organization_mcp_servers_disabled"`.